**Stops and signals: two kinds of limit on Claude tasks**

An application that calls the Claude API can limit a task in two ways, and they differ in who knows about the limit and who acts on it. A *stop* is imposed from outside the model. Either the application's code or the API applies it, and the model has no view of it. A *signal* is the reverse: a count placed where the model can see it, so that it can pace its work, with no mechanism behind it to force compliance.

Three quantities can be counted, and each has one limit of either kind.

*Tokens.* The stop is `max_tokens`. The API enforces it, and it applies to a single response. The signal is a task budget, whose scope is wider: it counts across the whole agent loop, meaning all the requests that make up one task. The model sees the budget, but reaching it halts nothing.

*Calls.* A cap on calls per task is the stop, and the application's code has to keep the count and end the loop. The signal is a last-call message, which lets the model know that it has one call left.

*Seconds.* The code's task timeout is the stop. Showing the model how much time has elapsed is the signal.

Two details separate the token pair from the others. `max_tokens` is the only one of the three stops that the API enforces, since the call cap and the timeout both live in application code. The token stop and the token signal also measure different spans, one response against an entire loop, so setting one does not stand in for setting the other.